A prompt audit, meaning the removal of patterns written for an older model from a system prompt, was measured on the migration from Claude Sonnet 4.6 to Claude Sonnet 5. In Anthropic's support-desk evaluation, which averaged 44 tickets over six system prompts, the audit took 14% off the cost per ticket on Claude Sonnet 5. Accuracy stayed the same, since the differences observed in the Sonnet runs were within noise.